New Java code for uploading and managing files with the Claude API carries no beta opt-in, because the Files API has left beta. It calls `client.files()` directly, on Anthropic Java SDK 2.56.0 or later. A codebase written earlier can be migrated to the same form. The sign that such a migration is still pending is the string `files-api-2025-04-14`, the old beta header, in its requests.